**Finding the Claude Code theme token for a mode's color**

While ultracode is on, Claude Code shows an `ultracode` tag on the input box border, and the custom theme token behind its color is `effortUltra`. The accent for accept-edits mode comes from `autoAccept`. Plan messages and the plan mode accent share `planMode`. The indicator for an IDE connection reads `ide`, and the one for fast mode reads `fastMode`. Each name is a key for the `overrides` object in a JSON theme under `~/.claude/themes/`:

```json
{
  "name": "Modes",
  "overrides": {
    "ide": "#50fa7b",
    "fastMode": "#fb923c"
  }
}
```